**A fix sends you to the tunnel's page: who goes, and where**

An engineer working through a fix for a Claude Enterprise MCP tunnel may reach a step that calls for another setup run or for revoking a certificate authority (CA). A documented step or fix of that kind is the only reason to take either action. When the tunnel's page in claude.ai is needed, someone with the Owner or Primary Owner role opens it by going to https://claude.ai/admin-settings/tunnels, which is **Organization settings > Tunnels**.